A listener's own music data is covered by six tools in the Melon plugin, which is listed in the Claude marketplace. Four of the names refer to recent content, playlists, most-listened songs and a liked list: `mymusic_get_recent_content`, `mymusic_get_playlists`, `mymusic_get_most_listened_songs` and `mymusic_get_liked_list`. The other two mention fan artists and "temperature": `mymusic_get_fan_artists_with_temperature` and `mymusic_get_my_fan_artist_temperature_history`. Together they make up Melon's "mymusic" group.